**Q: My deployed agent sits idle whenever a slow tool is running. Can it carry on in the meantime?**

It can if you turn on `async_tools`. This optional parameter of Create Deployment (`POST /v1/deployments`, in the Claude API's Managed Agents beta) defaults to `{"type": "disabled"}`, which makes the agent wait for tool results before resuming work. Setting it to `enabled` lets the agent keep working and respond to messages while its tool calls run. The choice applies to each session created from the deployment.

```json
{
  "async_tools": { "type": "enabled" }
}
```

Check model support first: with `enabled`, the request gets a 400 if any model that the agent can use does not support async tools.